For a developer who wants an agentic coding tool that operates in the terminal and acts directly on the repository at hand, Anthropic offers Claude Code. Addressing state and local government agencies in a webinar description, Anthropic says that the tool "runs in your developer's terminal, works directly on the repo in front of them." The webinar in question is "Claude Code for State and Local Governments."